**Q: Isn't "Claude on Google Cloud" just Vertex AI? A coworker says there are two versions now.**

Your coworker is right. Google Cloud offers Claude as two separate services, each with its own setup, and the difference is who runs Claude. With Claude Models on Google Cloud (Google managed), Google operates the models within Agent Platform, the Google Cloud product that used to be called Vertex AI. With the Anthropic managed service, Anthropic is the operator of the Claude API. Because the setup steps aren't the same, work out which of the two your company has before configuring anything.